Winning back lapsed customers starts with the owner deciding what to offer: a discount or free check-up, a plain personal note without an offer, or a phone call. In one worked case, owner Ray Okonkwo picks a call for Dana R., a note for the other two customers, and authorizes a free fall check-up for Bellhaven Apts. Drafting waits for his go-ahead, and each message needs his approval before it goes out. The case is the example report for review-reputation, a skill in Anthropic's small-business plugin.